Sven administers servers for a community radio station. While writing a rule to catch recursive deletes in Claude Code, he pauses over the backslash in his pattern. He is unsure which flavor of regular expression applies, and whether the backslash must be doubled because the setting sits in a YAML block.

The hookify plugin, published in Anthropic's claude-plugins-official repository, settles both questions in its `/hookify` command file. Rule patterns use Python regex syntax. They are written as raw strings, with no need to escape them in YAML. A raw string keeps each backslash as typed, so `\s+` is written with one backslash.

Sven's frontmatter, the YAML block at the top of the rule file, holds the pattern as is:

```markdown
---
name: warn-dangerous-rm
enabled: true
event: bash
pattern: rm\s+-rf
---
```

A file path pattern such as `\.env$` is written the same way.